A fitness app's coaching service has an identifier whose changing pod name sits in the middle, ahead of the stable part that tells it apart from neighboring services. The developer needs an access rule for the Claude API that survives pod restarts and still singles out this service.

The identifier is a SPIFFE ID from Idira Secure Workload Access, matched by a Workload Identity Federation rule. When a pod or container name appears earlier in the ID than the end, the rule needs two pieces. Put the `*` in `subject_prefix` at the position of the name. Then add a `condition` to the rule that checks the rest of the ID. The condition matters because a prefix ending in `*` gives access to every workload whose SPIFFE ID starts with it.